A platform engineer at an insurance company keeps a table of the plugins her organization built, keyed by the IDs that the Plugins API uses. To attach usage numbers, she has been comparing names by hand.

Rows from the Claude API's beta Get Plugin Usage endpoint, `GET /v1/organizations/analytics/plugins` (API key with the `read:analytics` scope), carry `organization_plugin_id`. It is the ID of the organization's own plugin that matches the row, and the Plugins API uses the same ID, so it joins directly to her table.

Three cautions apply. The value is null when there is no match or the ID is unknown. Usage reported for the ID may include other plugins that share the same name, so a figure can cover more than her company's plugin. A future API version will also move this ID to `plugin_id`.